# Support script: questions only the customer can answer

When a platform bills Claude API usage to a customer's organization through linked billing (beta, part of Claude Platform OAuth), several refusals depend on account details the platform can't see. Use these prompts, matched to the code in `error.details.error_code` on `/v1/messages`.

**For `403 user_profile_not_billable`, once the credential and the operator-only authentication setting are ruled out:**

- "How does your organization pay for its Claude API usage?" It must pay Anthropic directly. Some organizations billed through a cloud marketplace manage to link, and then each request billed to them is refused.
- "Have you set up billing yet?" New organizations can link first. Until billing exists, they get this `403` rather than the out-of-credit `402`. Ask them to buy credits at platform.claude.com/spending/billing, then resend the request.

**For `402 linked_organization_spend_limit_reached`,** the response doesn't name the limit. Reach someone with the Admin or Billing role and ask them to open the Claude Console:

- "Under Linked platforms, what cap is set on our app's page?" That cap replaces their default cap for all linked platforms.
- "Under Spend limits, has your monthly limit been reached?"
- "On the Billing page, do you have credit?" A positive balance isn't proof, since some credits can't pay for these requests.

**For `402 linked_organization_billing_unavailable`:** if it came before any reply, Anthropic can't bill the organization, for example because of a suspension, so ask them to check their Claude account and billing status. If it cut a reply, credit usually ran out, though a suspension can do it too, so ask them to buy credits or check the account. A non-streamed request returns `402` either way, so ask both.

After any purchase, tell the customer it can take some time to apply. If `user_profile_not_billable` or `linked_organization_spend_limit_reached` persists, try again later.